**Q: The server command I pass to the Python MCP tutorial client isn't working. I'm on Windows, if that matters. Where do I start?**

Take the client out of the picture first: run the server command on its own and check that the Model Context Protocol (MCP) server starts. If relative paths aren't working, switch to absolute ones.

Windows does matter, because the path must use either forward slashes or escaped backslashes. Either of these formats works:

```bash
uv run client.py uv --directory C:/projects/weather run weather.py
uv run client.py uv --directory C:\\projects\\weather run weather.py
```

To test the server alone, run just the part after `client.py`, which here is `uv --directory C:/projects/weather run weather.py`.